**Four assumptions about Claude model costs, checked against measurements**

**"A Fable model always outscores Opus."** On Anthropic's SWE-bench Pro subset, whose scores are not comparable to the public leaderboard, Claude Opus 5.5 at its default `medium` effort solved 92.8% of tasks. Claude Fable 5.1 at its default `high` solved 92.3% in a single run. The scores match within run-to-run noise, and both models largely saturate the subset. Opus 5.5 cost $0.22 USD per solved task, about a fifth of Fable 5.1's $1.19 USD.

**"A higher pass rate requires a different model."** Raising effort, the setting for how much a model thinks, can be enough. On 463 problems from that subset, Opus 5.5 solved 93.1% at its default ($0.22 USD per solved task), 95.5% at `high` ($0.30 USD) and 96.5% at `xhigh` ($0.75 USD). The last result equals Claude Fable 5.2 at `high`, 96.3% for $1.39 USD, for a little over half the cost.

**"The cheapest model is far behind."** On GPQA Diamond, Claude Haiku 5.5 at its default `medium` scored 85%, six points below the 91% that Opus 5.5 and Claude Sonnet 5.5 each scored. Its cost per correct answer was about a twentieth of Opus 5.5's and about a tenth of Sonnet 5.5's.

**"Spend is spread evenly across tasks."** It collects in the hardest ones, even when nothing fails. In a WideSearch run of 20 problems, two accounted for 43% of the spend and the cheapest half for 10%. Multimodel strategies on Claude Platform address this by applying frontier intelligence to those few tasks without paying frontier rates for the others.